**Q: My understanding is that I can give Apollo's enrich-lead skill only a role, like "CEO of Figma", and it works out who that is before enriching. Correct?**

Yes, that is how the Apollo plugin's enrich-lead skill is written, and "CEO of Figma" is its own example of ambiguous input. In that case the skill tells Claude to start with a people search by calling `mcp__claude_ai_Apollo_MCP__apollo_mixed_people_api_search` with relevant title and domain filters. The purpose of the search is to identify the person. Only after that does the skill have Claude proceed to enrichment, the step that retrieves the person's contact details. For ambiguous input the order is search first, enrich second.